Empty [] brackets in a draft from Claude can show where a statement was taken out. They appear when the prompt tells Claude to go back over what it wrote, seek a direct quote in the supplied documents for every claim, delete whatever lacks one, and mark each deletion with []. This after-the-fact check and retraction is a form of verifying with citations, a basic way to reduce hallucinations, meaning false or context-inconsistent text. Critical content in the remaining draft still needs validation.